**Warning before a login runs out**

Aisha administers a shared workstation where a scheduled script runs an agent under a stored claude.ai login. The script has stopped more than once because the login ended, and she now keeps a calendar reminder based on guesswork.

The TypeScript Agent SDK exposes `credential_expires_at` on `SDKResultMessage`, the final result message. It is an ISO 8601 timestamp for the expected end of the stored claude.ai login or Enterprise Admin Console sign-in, whichever comes first. The login can end as much as three days before its date, so her alert needs at least that margin.

```typescript
if (message.type === "result" && message.credential_expires_at) {
  console.log("Sign-in expected to end:", message.credential_expires_at);
}
```

The field is missing for other credentials and when no date is known. It needs Agent SDK v0.3.318 or later, and v0.3.347 or later for the Admin Console sign-in.